Who issues the key that lets a script manage an Anthropic organization? An organization admin creates it in the Claude Console, and the result begins with `sk-ant-admin`: the Admin API key. It is accepted by most Admin API endpoints, as is an organization-scoped API key linked to a user or a service account. No extra wiring is needed, since the default SDK client and the `ant` CLI pick up either key from `ANTHROPIC_API_KEY`.